After a business trip, Devon has a hotel invoice on his laptop and wants it filed in the storage app where his bookkeeper looks, without leaving his Claude chat.

Claude can deliver it through file transfers with connectors, a beta feature rolling out gradually on Pro, Max, and Ultra plans and off on Team and Enterprise plans until an owner turns it on. The app needs to be in the connectors directory, with file support added by its developer. Devon's steps:

1. Connect the app from the connectors directory.
2. Drag in or attach the invoice, or tell Claude which file to send. A file Claude made, such as an expense summary, qualifies too.
3. Say where it goes: "Put this in my Receipts folder."
4. If Claude asks for approval, check both the file and the app before allowing it.